The database for a food truck commissary's agent log marks three columns as required: display name, permissions, and account code. Inserts succeed for one kitchen client and fail for the next.

Those columns map to the customer-set claims of a workload authorization grant, the JWT that Anthropic sends for agents in Claude Managed Agents (in beta, available by request). Any of the three can be missing:

- `nickname` is the agent's name, truncated to 64 characters, and it might be absent.
- `scope` is the scope configured on the customer's credential, if there is one.
- `aud_tenant` is the commissary's own identifier for the customer's account, present if the credential includes one.

The columns should allow empty values. Two cautions apply: `nickname` shouldn't be used for authorization, and a server that relies on `aud_tenant` rejects any grant that lacks it.